What a subtitle-translation studio cares about is whether its professional reviewers accept Claude's translated subtitles. A full reviewer pass takes a week, so the developer scores each prompt version on something quick: whether lines stay short and character names are preserved.

That quick check is a behavioral proxy, a behavior assumed to track the real outcome. An eval used with `/claude-api hillclimb`, the loop that changes an app and re-scores it each round, should measure the outcome being improved, here reviewer acceptance, and not merely something believed to correlate with it. A proxy is allowed when the real outcome is too expensive to measure every round, on two conditions. The use of a proxy is stated up front, before the rounds begin, and the winning version is run on the real eval, the reviewer pass, once at the end.